**Q: We're moving an agent from the Messages API over to Claude Managed Agents. Today we send `task_budget` to keep token spend in check. Does that carry over?**

No. Claude Managed Agents does not support task budgets, so you need a different control after the move: session budgets, which are the way to cap spend in Managed Agents. Task budgets are the beta Messages API feature that tells the model how many tokens it has for an entire agentic loop, set through `output_config.task_budget` along with the `task-budgets-2026-03-13` header. Keep that setting for any workloads that stay on the Messages API with a supported model, and use session budgets for whatever runs in Managed Agents.